# Browser use tool: availability questions and answers

The browser use tool gives Claude control of webpages in a browser operated by your own application. These answers cover where and with what it can be used.

**Is it in beta?**
The tool itself is stable. The beta label belongs to the browser toolset class that ships in the Python and TypeScript SDKs. That class, or a partner's integration, is the recommended place to begin, and handling the tool calls yourself remains an option.

**Which platforms offer it?**
Its status is stable on each of these:

- Claude API
- Amazon Bedrock, including bedrock-runtime
- Claude Platform on AWS
- Claude Models on Google Cloud, in both the Anthropic managed and Google managed forms
- Microsoft Foundry

**Can a Claude Managed Agents agent use it?**
Not at present. The tool is unavailable in Claude Managed Agents.

**Which models work with it?**
Fourteen models are supported:

| Family | Model IDs |
|---|---|
| Fable | `claude-fable-5-2`, `claude-fable-5-1`, `claude-fable-5` |
| Mythos | `claude-mythos-5-2`, `claude-mythos-5-1`, `claude-mythos-5` |
| Opus | `claude-opus-5-6`, `claude-opus-5-5`, `claude-opus-5`, `claude-opus-4-8` |
| Sonnet | `claude-sonnet-5-6`, `claude-sonnet-5-5`, `claude-sonnet-5` |
| Haiku | `claude-haiku-5-5` |

**Does it qualify for zero data retention?**
Yes, the tool is eligible for zero data retention (ZDR), with restrictions that apply to Covered Models. It is a client-side tool, meaning it executes in your environment. Anthropic neither runs the browser actions nor retains page content beyond standard API handling.